**`invalid_request_error` on a project delete that looks well-formed**

*What's wrong with my request? Claude Enterprise, Compliance API, classic project. Status is 409:*

```json
{
  "error": {
    "type": "invalid_request_error",
    "message": "The \"claude_proj_01KGp4eZNug9ri4kE35RSppq\" project cannot be deleted as it has chats attached to it. Delete or detach all chats, and try deleting the project again."
  }
}
```

The problem is the project's state. A classic project, the kind that bundles chats (`is_coordinated` is `false`), can't be deleted while any chat remains attached.

Each attached chat has two ways out. You can delete it with `DELETE /v1/compliance/apps/chats/{claude_chat_id}`, which permanently removes the chat along with its messages and attached files. Or it can be moved out of the project from claude.ai. When no chats are left in the project, call Delete project again.